**429 error from the Claude API**

A 429 error is what the Claude API returns when an organization exceeds a rate limit. Going over any one of the three limits is enough to trigger it: requests per minute (RPM), input tokens per minute (ITPM) or output tokens per minute (OTPM). The error describes which rate limit was exceeded, so a developer can tell whether request count, input tokens or output tokens caused it.